Trying out an encryption key for stored Claude data with the plan of detaching it later will not work. Neither will attaching a temporary key now and substituting the intended one afterward. An attached key can't be removed, and another key can't take its place. This commitment belongs to customer-managed encryption keys (CMEK), the feature through which Anthropic encrypts certain data at rest using a key that the customer holds in its own cloud key service.